On-call engineers report that their incident-response assistant occasionally seems to lose the thread of an outage. The developer suspects the moments when a conversation shifts from Claude Fable 5.2 to another model, yet every request succeeds and the logs show no failure.

The silence is by design: in a model switch, the Claude API drops the Claude Fable 5.2 `thinking` blocks that the new model can't read and carries on. To see the drops, the developer sends the beta header `thinking-binding-controls-2026-08-01`. With it, `input_transformations` lists each dropped block, and every such entry has `reason: "model_binding_mismatch"`.

Logging those entries beside the incident ID shows which turns ran without the earlier reasoning, which the developer can compare with the engineers' reports.